`/wasted-spend` is a command in Windsor.ai for Paid Media, a plugin that Windsor.ai made for managing ad campaigns from Claude. It looks across all connected ad platforms for ad spend that is not converting. It can also fix what it finds, on one condition: the fix is applied only after the user approves it.